Whenever the mail provider has a brief outage, Tomás's inbox agent tears down its connection and subscribes from scratch. His code treats anything containing the word "error" as fatal.

That is too aggressive for a push stream in the MCP Events extension (SEP-3415, created 2026-10-05). On an `events/stream` subscription, `notifications/events/error` describes a recoverable failure, such as one upstream fetch that did not succeed:

```json
{"jsonrpc":"2.0","method":"notifications/events/error","params":{"error":{"code":-32603,"message":"UpstreamError","data":{"reason":"Gmail API 503"}},"_meta":{"io.modelcontextprotocol/subscriptionId":1}}}
```

The stream stays open and the subscription remains active. Retrying and resuming are the server's job. The only notification that ends a subscription is `notifications/events/terminated`. Tomás should log the error notification, keep reading the stream, and reserve his "subscription ended" handling for `notifications/events/terminated`.